**Q: New to this. My stored chunks are vectors, but the user types a plain English question. How can the two be compared?**

You convert the question into the same embedding format as the chunks. An embedding is a numerical vector representation of text, and once the question has one, it can be compared against the stored embeddings.

The Claude Academy course "Claude with Amazon Bedrock" does this in step 4 of its RAG (Retrieval-Augmented Generation) flow. The Python code calls `generate_embedding`, the function that also embedded the document chunks in step 2:

```python
user_embedding = generate_embedding("What did the software engineering dept do last year?")
```

Step 5 then passes `user_embedding` to the vector store's search to find the most similar chunks.